**Q: Our admin marked a connector tool as "ask", and in my terminal I get a prompt every time. In the Claude desktop app's Claude Code session it just runs. Is that a bug?**

That's expected in the desktop app's local and SSH sessions. There the app delivers claude.ai connectors to Claude Code itself, and your organization's `ask` setting, which demands approval on every call, doesn't get passed along. Claude Code therefore treats the tool like any other and applies the session's ordinary permission rules, which may or may not prompt.

The `blocked` setting does carry over: the desktop app removes blocked tools before it hands the connector to Claude Code.